**Q: What is `custom_id` actually for in a Claude Message Batch? It looks like a cosmetic label to me (Rust SDK).**

It is how you connect each result to the request that produced it. Message Batch results arrive in any order, so a result's position tells you nothing. The `custom_id` you set on a `BatchCreateRequest` comes back as `line.custom_id` on that request's result line.

```rust
// When building the request
let request = BatchCreateRequest::builder().custom_id("request-2").params(params).build();

// When reading results
let mut results = batches.results(&batch.id).await?;
while let Some(line) = results.try_next().await? {
    let id = line.custom_id; // "request-2" on that request's line
    println!("Got a result for {id}");
}
```

In the Anthropic Rust SDK, choose ids that your program can trace back to its inputs, and look each result up by `line.custom_id`.